**Where reconnection belongs after a Zoom WebSocket error**

An error on a Zoom WebSocket is followed by a `close` event, so the logic for reconnecting can live in `ws.on('close', (code, reason) => ...)`. That leaves the error listener with logging as its whole job:

```javascript
console.error('WebSocket error:', error);
```

The Zoom plugin's error-handling example divides the work this way and marks it with the comment "The 'close' event will follow, handle reconnection there" inside its `ws.on('error')` handler. The example appears in `connection.md`, part of the websockets skill of the partner-built Zoom plugin in the anthropics/knowledge-work-plugins repository.